Priya is in her third year of a chemistry degree and has typed the same question into a chatbot four times: "Just tell me what job I should do." Each answer names a different profession, and none of them feels like hers.

Claude Academy's course AI Fluency for Students addresses this in the lesson "AI in career planning." The lesson teaches students to treat an AI such as Claude as a thinking partner, meaning a collaborator that helps them research and reflect. It steers them away from using AI as a machine that makes their decisions or turns out generic content for them.

For Priya, that changes the request. She would stop asking Claude for a verdict and tell it that she is exploring career options, wants help researching and reflecting, and intends to discover for herself what is right for her.